Real identifiers (`AGENT_ID`, `AGENT_VERSION`, `ENV_ID`, `SESSION_ID`, `MEMSTORE_ID`, `VAULT_ID`, `DEPLOYMENT_ID`) collect in `IDS.env` while `launch.sh`/`LAUNCH.md` run through the Claude Managed Agents create calls in order. The plan behind them is split by purpose: decisions and rationale in `build-sheet.json`, agent config in `agent.json` or `agent.yaml`, packages and networking in `environment.json`, the rubric in `outcome.md`, and the `user.define_outcome` or `user.message` payload in `kickoff.json`. Only scheduled agents get `deployment.json`, with cron schedule and initial events. Anthropic's launch-your-agent skill writes all of this to `./my-agent/`.